After a successful trial in two branches, a hardware-store chain plans to roll out its staff product-lookup helper to every location. The developer never chose a level of service for the trial's Claude API calls, and he assumes the rollout requires moving to something bigger.

His calls have been running on the Standard service tier, which is the default for all Claude API requests. Standard is meant for both piloting and scaling everyday use cases, so the same tier covers the trial and the rollout.

What Standard does not give him is guaranteed capacity. The API prioritizes Standard requests alongside all other requests, with best-effort availability. Service tiers are a legacy feature, and commitments for Priority Tier, the tier served ahead of other traffic, can no longer be purchased. If the chain decides best effort is not enough, the route to guaranteed capacity is Anthropic sales.